**Hi all, I've been asked to check whether our Anthropic Java SDK version can work with compliance review cases and with Google-managed data controls. We're on 3.13.0. Are we covered?**

Not yet, since you're one release short. Version 3.14.0 of the Anthropic Java SDK, released on 2026-11-24, added support for compliance review cases, notices and items. It also added Google-managed data controls in two places: for Google Cloud projects and for user profiles.

The remaining feature in 3.14.0 was a shorthand for specifying a federation rule's service account target. Your version, 3.13.0, came out a day earlier (2026-11-23) and predates all of these additions, so move to 3.14.0 or later.